Some pet owners tell a veterinary clinic that vaccination reminders never show up. The clinic's developer finds that several of them joined through their Claude accounts and have addresses at `private.icloud.com` on file, copied straight from login.

When signing in with Claude, a Beta Service on Claude Platform, the ID token's `email` claim holds the address on the person's Claude account. That address can be an Apple relay address on either `privaterelay.appleid.com` or `private.icloud.com`, and messages that an app sends might not reach it.

The remedy is to ask the person for a contact address. After validating the ID token, the clinic's code can compare the domain of `email` with those two names. On a match, it can prompt the owner for an address where reminders should go.